Protecting an organization's tool in Claude Code's tool listing does not protect its calls: on a tool the organization added, a `tool.call` hook from a person's plugin still runs above the organization's. The listing guard itself works from names only and never inspects a schema. An error that occurs once it holds the organization's listing leaves that listing in force. If it has not read the listing, it refuses, and the engine retains the previous answer. This guard is the built-in sec-default mod's hook on `tool.list`.